Every quarter a telesales trainer gets a fresh cohort, and her developer must see who is in her supervision group, clear it out and load the new people. The Zoom Phone API handles this through a monitoring group's `monitor_members` path. As listed in the Zoom plugin's Phone reference in Anthropic's knowledge-work-plugins repository, three operations share it:

```
GET    /phone/monitoring_groups/{monitoringGroupId}/monitor_members   listMembers
POST   /phone/monitoring_groups/{monitoringGroupId}/monitor_members   addMembers
DELETE /phone/monitoring_groups/{monitoringGroupId}/monitor_members   removeMembers
```

`listMembers` gets the members of the monitoring group, and `addMembers` adds members to it. `removeMembers` is the sweeping operation: it removes all monitors or monitored members from the group, which fits the quarterly reset. The developer supplies the group's `monitoringGroupId` in each path and calls it under the base URL `https://api.zoom.us/v2`.